The `anthropic_beta_memory_stores` data source, which lists memory stores in the Anthropic Terraform provider, takes five arguments, and all five are optional: `betas`, `created_at_gte`, `created_at_lte`, `include_archived` and `max_items`. None is required, so an empty block is a complete configuration. Any of the five can be added when needed.

```hcl
data "anthropic_beta_memory_stores" "example" {
  include_archived = true
  max_items        = 50
}
```